**Q: We just built our first agent with the Claude Agent SDK, and I'm dreading writing all the tracing code by hand. Does Datadog have anything ready-made for that?**

It does. According to the Claude Marketplace listing for Datadog Agent Observability, Datadog provides out-of-the-box integrations for both Anthropic and the Claude Agent SDK. These integrations automatically capture traces, which are records of the steps a request or workflow goes through, along with performance telemetry, the measurements that show how the system is running. Datadog says that this automatic capture makes Claude-powered agents easier to monitor and to optimize.